**I always thought thinking blocks were portable: save them, send them back, done. Is that no longer true?**

It depends on the model. Claude Fable 5.2, Claude Mythos 5.2, Claude Fable 5.1, Claude Mythos 5.1, Opus 5.5+, Sonnet 5.5+ and Claude Haiku 5.5 apply a check called preserved thinking. On these models, every `thinking` block has a `signature` that records the conversation that produced it. When you replay the block through the Claude API, it remains valid only if the conversation in front of it matches that record. Saving blocks and sending them back works as long as you leave earlier content alone. The Prefix checks page lists the affected models, and its advice is to go append-only: add to the end and change nothing already sent.